**When a gateway alias gets a 1M token window**

A developer points Claude Code at an LLM gateway and selects a model by the gateway's own alias. Because Claude Code doesn't recognize that ID, it falls back to assuming 1M tokens of context, the behavior in place from v2.1.323 onward. How the developer connects to the gateway makes no difference here. If the real model offers another size, correct the assumption on the client by declaring the actual window for the custom or gateway ID. This is the context window setting, one of two client-side settings for unrecognized model IDs.